**`name` and `body` on peer-message session events**

`name` and `body` are structured fields that version 0.3.205 of the Claude Agent SDK for TypeScript added to peer-message session events. The `name` field exposes the display name of the sender, and the `body` field exposes the decoded message body. A consumer handling these events can read each of the two values from its own field.